**Looking for IP ranges to put in a firewall rule**

A network engineer preparing firewall rules for Claude Desktop might find the IP addresses page in the Claude API documentation and assume it lists the destinations needed. For a government deployment, that assumption is wrong: those addresses belong to the Claude API. No published IP addresses exist for the service and sign-in hosts used by Claude for Government.